# Decision guide: should the environment key enter the Modal Sandbox?

The Modal demo in anthropics/claude-quickstarts runs each managed-agent session in its own Modal Sandbox, and it deals with two credentials. The environment key belongs to the whole self-hosted environment. The per-session `secret` comes with a single work item and contains a sessions token scoped to that one session.

**The default: the key stays in the webhook function.** An agent in the Sandbox runs arbitrary bash, so it can read anything the Sandbox holds. For that reason the Sandbox receives the per-session `secret` and nothing else, and a leaked token cannot claim another session's work.

**What the default costs.**

- Skills are not downloaded, because the skills API accepts only the environment key. The runner logs `failed to download skill` and continues.
- A work item that arrives without a secret does not run. Some environments do not issue per-session secrets, and the webhook force-stops such an item and logs `REFUSED`.

**The override.** Adding `ALLOW_ENVIRONMENT_KEY_IN_SANDBOX=true` to the Modal secret lets a secretless item run with the environment key inside the Sandbox. It also restores skill downloads.

**How to choose.** Ask whether every session in the environment trusts every other session. If the answer is yes, the override is acceptable. If the answer is no, leave it off, even when skills are missing or items are being refused.

**Applying the change.** The flag lives in the Modal secret `self-hosted-sandboxes-secrets`, and secrets are read when a container starts, so changing it needs no redeploy. Edits to `modal_sandbox_webhook.py` or `sandbox_runner.py` do need one, and running `modal app stop self-hosted-sandboxes` beforehand gives a clean slate while iterating.